The Recruiter BFF plugin, a free job search tool listed in the Claude marketplace, includes eight skills. They are application-tracker, contacts, evaluate-role, find-jobs, interview-guide-engine, job-search-automation, job-search-setup and your-materials. Each skill handles one part of a job search, such as scoring a posting, tracking applications or preparing for an interview.